**Why a plugin eval summary can lack `WITH`, `W/OUT`, and `Δ`**

A Claude Code plugin eval normally compares two sets of runs, one with the plugin and one without it, and reports them as `WITH`, `W/OUT`, and their difference `Δ`. When just one of those sets, called an arm, is run, `claude plugin eval` prints a different table. A command that includes `--ablation none`, for example, produces a summary whose columns are `SCORE` and `PASS%` instead.